# How to edit an existing Word file with the docx skill

Anthropic's article "How to create Skills: Key steps, limitations, and examples" (November 19, 2025) prints the docx skill as an example. A skill is a set of custom instructions, written in a SKILL.md file, that extends Claude's capabilities for a task. This one treats a .docx file as a ZIP archive of XML files and gives Claude four steps for changing a document that already exists.

**Step 1. Read the reference file.** Claude is to read `ooxml.md`, a file of about 600 lines, from start to finish. The skill labels this mandatory and says never to set range limits on the read. The file holds the API of the Document library and the XML patterns for editing document files directly.

**Step 2. Unpack the document.** A script expands the Word file into a directory:

```bash
python ooxml/scripts/unpack.py <office_file> <output_directory>
```

**Step 3. Write and run a Python script.** The script uses the Document library, a Python library for OOXML manipulation, described in the "Document Library" section of `ooxml.md`. Common operations have high-level methods, and complex scenarios can be handled through direct DOM access. When the job is redlining, meaning review with tracked changes, the script finds nodes with `get_node`, makes the changes and then calls `doc.save()`.

**Step 4. Pack the result.** A second script turns the directory back into a Word file:

```bash
python ooxml/scripts/pack.py <input_directory> <office_file>
```

The two scripts take their arguments in opposite order: `unpack.py` takes the file first, and `pack.py` takes the directory first. For a directory called `unpacked`, the skill shows this call:

```bash
python ooxml/scripts/pack.py unpacked reviewed-document.docx
```